A nightly Compliance API export that leaves a local session transcript unfinished should save the session ID for the next run and forget its position in the transcript. Picking that session up again means walking its messages from the start, with no cursor in the first request. The reason is an expiry rule on the messages endpoint for local sessions, which run on users' machines: 24 hours after a walk's first page, its `page` cursors expire.